A commodity manager is drafting instructions for vendors bidding on a turned shaft. She wants to tell them exactly what to send back and by when, and needs a checklist of fields.

The `supplier-quote-request` skill in Anthropic's Claude for Manufacturing plugin supplies one in Step 6. Claude sets a response due date and a mandated bid structure, meaning a required layout for every supplier's reply. The structure asks for unit price at each quantity separately, tooling priced separately, and tooling ownership. Lead time is split into first article and production. Suppliers also give their minimum order quantity, currency and validity period, and they list exclusions rather than leaving them implied. The lead time here is the supplier's own quote, separate from the delivery dates the buyer states in Step 3. Claude reads `reference/bid-comparability.md` for this step.